`svac_...` is the ID form of the Anthropic-managed service account that can show up in the usage report of the legacy Usage and Cost API (`/v1/organizations/usage_report/messages`, for Claude Console organizations). Usage from some Claude Managed Agents sessions is reported under this account. Anthropic manages it, and it isn't listed together with the service accounts that the organization creates itself.